`next_page`, `page` and `limit` control pagination on List Connectors (`GET /v1/organizations/connectors`) in the Claude Connectors API, a beta API for Claude Enterprise organizations only. Each response holds a `data` array of connector objects and a `next_page` value, which is a token or null. Sending that token as the `page` query parameter fetches the following page; `page` is an opaque cursor. `limit` sets the page size, from 1 to 100, and defaults to 20.

```bash
curl 'https://api.anthropic.com/v1/organizations/connectors?limit=100' \
    -H 'anthropic-version: 2026-10-21' \
    -H 'anthropic-beta: ce-connectors-2026-09-16' \
    -H "Authorization: Bearer $ANTHROPIC_API_KEY"
```